**Scope of Claude Code's worktree isolation checks**

Claude Code's worktree isolation checks block certain file edits, commands and git redirects aimed at the main checkout while a session is isolated in a git worktree. They extend to every subagent Claude spawns from that session, and subagents running in a worktree of their own carry them too. Enforcement is the same for interactive sessions and for sessions started in the background. The checks apply to the repository you launched Claude Code from, and they also cover the main checkout that a linked worktree is linked from.